Running Claude Code with its Chrome flag in an environment that has an exclusive `managed-mcp.json` can be allowed through a managed setting added in version 2.1.282. The command in question is:

```bash
claude --chrome
```

When Chrome is blocked, the error that Claude Code shows from 2.1.282 names the setting that lets the two coexist. That setting is `allowClaudeInChromeWithManagedMcp`.